**Glossary: terms in Claude API organization webhook events (beta)**

**Customer-owned storage event.** A notice that one of your buckets failed the check Anthropic runs daily, or has passed it again.

**Encryption key event.** A notice about a customer-managed encryption key: your key management service (KMS) keeps refusing it, or it's working again.

**Enforcement action.** A restriction or ban that Anthropic places on a user profile. A profile's `enforcement_actions` list holds the open ones, each with `type` (`restriction` or `ban`), `id`, `reason`, `opened_at`, and `expires_at`, which can be `null`.

**`enforcement_status`.** A one-word summary on the profile. An open ban gives `banned`, any other open action gives `restricted`, and no open action gives `unrestricted`. Handle a value outside these three as `restricted`.

**User profile event.** Either of the two event types below. Neither is delivered today, since Anthropic doesn't send them, but registering an endpoint and writing a handler are both possible.

**`user_profile.enforcement_action_opened`.** Marks a new enforcement action. Actions that predate your endpoint's registration, or predate Anthropic enabling delivery for your organization, never produce it. They show up on the profile all the same.

**`user_profile.enforcement_action_resolved`.** Marks an action's end, through Anthropic resolving it or `expires_at` passing. A profile deletion closes open actions without this event.

**`id` (top level).** The event's own identifier, such as `whe_4f2a9c1e7b3d5a8f0e6c2b9d1a7f3e5c`.

**`data.id`.** In a user profile event, the profile's ID, such as `uprof_011CZkZCu8hGbp5mYRQgUmz9`.

**`data.enforcement_action_id`.** The action's ID, which begins with `enac_`. It sits beside `data.type` and `data.organization_id`. The payload includes neither the action nor the profile itself.